**If I take the thinking out of an assistant turn after pruning old messages, doesn't the whole turn become useless? I assumed Claude needs the reasoning attached or it skips the message.**

Claude doesn't skip it. On Claude models with preserved thinking, such as Claude Opus 5.6, a turn that you keep after your own summary or cut is still read by the model once its thinking is gone. That holds whether your code removed the thinking or you sent `"drop_block"`, the beta option tied to `thinking.block_binding`. What Claude goes without is the earlier reasoning for that turn. Leaving that thinking in and doing nothing else is the case that causes trouble: it fails the Claude API's prefix check, since the messages it followed are no longer in the conversation.